**Q: I love coloring one word in a headline so it pops. A colleague says the frontend-design skill in anthropics/claude-plugins-official treats that as a giveaway of a generated page. True?**

Your colleague is right. The frontend-design skill lists three default typographic treatments for Claude to avoid and calls them "the commonest tells of a generated page":

- Accenting just a single word or phrase in a headline, for example by putting one word in italic, in bold or in a different color.
- Using all caps for labels.
- Adding unnecessary typographic labels above content.

A colored headline word is a direct case of the first item, and switching the accent to italic or bold falls under the same item.